After a workload identity federation rule is archived successfully in the Claude API, the HTTP 200 response body is the rule itself, typed as a `BetaFederationRule` object. On the request side, neither `anthropic-version` (a string) nor `anthropic-beta` (an array of AnthropicBeta) is mandatory; both headers are optional. These request and response shapes describe the beta Archive Federation Rule endpoint, whose path is `/v1/organizations/federation_rules/{federation_rule_id}/archive` and whose method is POST.